# Porting a Structured Outputs Model From PHP to Ruby

A team that moves a service between languages has to restate its schema classes. Both the Claude PHP SDK and the Claude Ruby SDK generate the JSON schema for structured outputs (the stable Claude API feature that shapes a response to a schema) from a class, but the declarations differ. Here is a contact record in PHP:

```php
use Anthropic\Lib\Attributes\Constrained;
use Anthropic\Lib\Concerns\StructuredOutputModelTrait;
use Anthropic\Lib\Contracts\StructuredOutputModel;

class Address implements StructuredOutputModel { use StructuredOutputModelTrait; public string $street; }

class Contact implements StructuredOutputModel
{
    use StructuredOutputModelTrait;

    #[Constrained(itemClass: Address::class, minItems: 1)]
    public array $addresses;

    #[Constrained(description: 'Informal name, if given')]
    public ?string $nickname;
}
```

The Ruby counterpart:

```ruby
class Address < Anthropic::BaseModel
  required :street, String
end

class Contact < Anthropic::BaseModel
  required :addresses, Anthropic::ArrayOf[Address], min_items: 1
  optional :nickname, String, doc: "Informal name, if given"
end
```

Four translations took place.

1. **The class itself.** PHP needs two pieces, the `StructuredOutputModel` interface and the `StructuredOutputModelTrait` trait. Ruby needs one: inherit from `Anthropic::BaseModel`.
2. **Required and optional fields.** PHP infers them from the type, with non-nullable properties required and `?type` optional. Ruby states them with the `required` and `optional` declarations.
3. **The list of nested models.** PHP puts `itemClass: Address::class` and `minItems: 1` in one attribute, and both are sent in the schema for the API to enforce. Ruby gives the element type to `Anthropic::ArrayOf[Address]` and passes `min_items:` (or `max_items:`) as a keyword on the `required` or `optional` line. Those keywords do not go on `ArrayOf`.
4. **The field description.** The PHP argument `description` becomes the Ruby keyword `doc:`, which adds a description to the field for a more informative schema.